**Q: Anthropic just finished moving our org off Standard and Premium seats. Does anyone actually have to do anything, or is it only the admins?**

Everyone should log out of Claude and log back in. Once Anthropic completes the Claude Enterprise migration from Standard and Premium seats to the single usage-based Claude Enterprise seat, that step applies to all employees: the Primary Owner, the Owners and ordinary Users. Wait until the migration is finished before asking people to do it, because users may not be able to access Claude while the transition is running. Seats convert in place, so nobody needs a new invite, and signing out will not cost anyone their conversations, projects, memories or uploaded files.